Months after launch, a developer tightens a library-catalog agent's stored key so that it goes only into request headers. The update sends `{"header": true}`, yet the key can still be placed in request bodies.

The cause is how Claude Managed Agents (beta) treats `injection_location` on a vault's environment variable credential. This setting chooses which parts of an outgoing request receive the real secret. The original create request omitted the object, which enabled both locations. An update changes only the fields it sends, so `body` stayed on.

The fix is to name both fields, in create requests and in updates:

```json
{"header": true, "body": false}
```

The developer should first check that the catalog service reads its key from a header, because a service that looks in the body would receive the placeholder and reject the request. These credentials are not available with self-hosted sandboxes.